# Troubleshooting: Limit Notifications on the Free Claude Plan

**Symptom:** While chatting in the Claude apps on the free plan, you get a notification about a limit.

Claude notifies you in two situations, so read the message to see which one applies.

**Case 1: You have reached your usage limit.**
The free Claude plan has a session-based usage limit, and that limit resets every five hours. You can wait for the reset or move to a plan with more usage. Anthropic sells several paid subscriptions that include additional usage and additional features, and the Plans & Pricing page at claude.com/pricing lists them.

**Case 2: Your prompt exceeds the available context window.**
The context window is the amount of text Claude can take in at once. This notification concerns the size of your prompt relative to the available window, and not the number of messages you have sent.

**Related symptom: The limit arrived after fewer messages than last time.**
On the free plan, the number of messages you can send is not fixed. It varies based on demand, so two sessions can allow different amounts. Anthropic may also impose other types of usage limits to keep access fair for all users, which means the five-hour session limit is not necessarily the only one you can meet.